**Connection died mid-stream, I resent the same continue request, and now it says `thread_already_continued`. I never saw the reply!**

In the message threads beta of the Messages API (header `message-threads-2026-08-12`), each response `id` can be continued only once, and this 400 means the `id` in your `previous_message_id` has already been used. What to do depends on whether you hold the response that came from that use.

If you have it, continue from the latest response `id`:

```json
"thread": {"type": "continue", "previous_message_id": "<latest response id>"}
```

In your case the response never reached you, so replay: send the full conversation from your own copy, with `system` and `tools`, in a new request carrying `"thread": {"type": "create"}`.